A freelance illustrator who tinkers with automation asks how many files he must create before a Claude Code add-on exists at all. The hello-world sample in `minimal-plugin.md`, part of the plugin-dev plugin's plugin-structure skill in the anthropics/claude-plugins-official repository, answers with two. The first is the manifest, `plugin.json`, which sits in a folder named `.claude-plugin`. The second is a single command written as a markdown file, `hello.md`, inside a `commands` folder. Their paths relative to the `hello-world/` directory are:

```
.claude-plugin/plugin.json
commands/hello.md
```

Nothing else appears in the sample's directory layout. He can create the `hello-world` folder, add the two subfolders, write one file in each, and have the same structure as the example.